**The Flask service for our Claude support agent is up and returns answers. Can we call the integration finished?**

Not yet, because you have completed the first of two steps. Integrating Claude into a support workflow begins with the API wrapper, which your Flask HTTP service provides. The second step is building a web interface: a user-friendly web UI through which customers interact with the Claude-powered agent.

If you also plan to stream replies, the front end takes on more work. It has to handle incoming chunks of text and display each one on arrival, which simulates real-time typing.